Marco, a sales coordinator, opened Claude one morning and found it asking him to log in again, after weeks of staying signed in. His employer deploys Claude Desktop on 3P (with a third-party inference provider) on Microsoft Foundry with in-app Entra ID sign-in.

The **Sign in again** prompt appears when the app can no longer renew the credential silently. For the device-code and browser flows, that means the stored refresh token has expired or been revoked. For the broker flow, it means the operating system's broker can no longer renew the token silently. Marco clicks the prompt, and it reopens whichever sign-in flow his administrator configured in `inferenceFoundryAuthFlow`. He should finish within the time limit: five minutes for device-code or broker sign-in, ten minutes for browser sign-in.